**Letting Claude finish a turn that stopped mid-search**

To get the rest of a turn that halted at the server-tool iteration limit, the next Messages API request ends with Claude's own output. The prior conversation stays, and the halted response's `content` is appended as an `assistant` message with no edits. A `server_tool_use` block that lacks its result is left in place. No user message follows, and the `tools` array matches the one sent earlier. This is the continuation procedure for the `pause_turn` stop reason when the Resumable Messages beta is not enabled on the request.